Reading the summary of his latest round of overdue reminders, a web designer sees a note that PayPal was checked over a shorter period than his other payment tools, and he wonders why.

Before drafting reminders, the invoice-chase skill in Anthropic's Small Business plugin checks connected processors for recent payments, so that customers who have just paid aren't chased. The window is 14 days everywhere except PayPal. PayPal is queried over 7 days, or 3 days on a rate-limit retry, because wider windows trigger its 429s, the errors it returns when rate-limiting. The skill tells Claude to say in the summary when PayPal ran on the short window, which is the note the designer saw. It tells him that PayPal's check covered fewer days than the 14 used for the others.